A junior developer at a property management company has three Zoom credentials from her team lead: an account ID, a client ID and a client secret. She has installed Zoom's official client library and doesn't know how to hand those values to it.

The Zoom Rivet example in the partner-built Zoom plugin's OpenAPI reference (anthropics/knowledge-work-plugins) shows the setup in TypeScript. Rivet, Zoom's official API client library, is imported from `@zoom/rivet`, and the client is built with three options read from environment variables:

```typescript
import Zoom from '@zoom/rivet';

const zoom = new Zoom({
  accountId: process.env.ZOOM_ACCOUNT_ID,
  clientId: process.env.ZOOM_CLIENT_ID,
  clientSecret: process.env.ZOOM_CLIENT_SECRET,
});
```

She sets `ZOOM_ACCOUNT_ID`, `ZOOM_CLIENT_ID` and `ZOOM_CLIENT_SECRET` in her environment, and the resulting `zoom` object is what the example uses for its later calls. The reference lists Rivet's auth handling as automatic token management, where a client generated from the OpenAPI specs handles auth manually.